Terraform is printing warnings about `-target` and waiting for confirmation. The engineer, who is ending Anthropic's access to the Amazon S3 bucket behind a candle maker's product-copy tool, isn't sure whether to continue.

Those warnings are expected. For customer-owned storage under Enterprise Frontier Safeguards (EFS, in beta), the goal is to remove only the roles and their policies so that the data is kept. The removal command is in the Terraform file's header. It runs in the folder that holds that file, with the region and values used at setup.

Before typing `yes`, the engineer reads the plan and confirms that each listed resource is an `aws_iam_role` or an `aws_iam_role_policy`. Dropping `-target` to silence the warnings doesn't work: plain `terraform destroy` fails and destroys nothing, because the key, the bucket, its settings, and its bucket policy carry `prevent_destroy`.